**`/exit` before `/resume` on an SSH host**

`/exit` in a terminal ends a Claude Code session where it ran, and users should do that before resuming it with `/resume` in Claude Desktop (Amazon Bedrock, Linux or macOS SSH host, 6.28899.6 or later). The resumed session continues in the same file, so messages can drop out of a conversation that is open in two places. When Claude Desktop sees another process on the host, it warns `This session may be open somewhere else`, but it doesn't always see one.